**Q: I'm building a custom role in Claude Enterprise for the person who assigns plugins to teams. Libraries is set to Can manage. Is that enough?**

Not by itself. To set a plugin's availability for a user group, a custom role needs two permissions together: **Libraries** set to **Can manage** and **Identity & Access** set to **Can view**. Add the second one in the roles editor at **Organization settings > Roles**. Owners and Primary Owners can set group availability without a custom role. With the right access, the person opens a plugin's menu on the **Inventory** tab or **Plugins** page in **Organization settings** and selects **Group access…**.